A $100K liability cap can be functionally uncapped. If indemnity for data breach, IP and confidentiality is carved out and left without a limit, the cap misses the claims that actually come up in SaaS disputes. To show this in a review, Claude is asked to list the carveouts above the cap, list what is really capped below it, and judge the capped surface as meaningful or nominal given the vendor's risk profile. This reasoning is the cap-carveout dimension of the vendor-agreement-review skill in the commercial-legal plugin of Anthropic's claude-for-legal repository.